**Q: We set everything up in the Enterprise Admin Console for Claude Desktop. That means our users are locked into those settings now, right?**

No. The Enterprise Admin Console alone doesn't keep a device on your organization's Claude Desktop settings. The app applies those settings on the device itself, and it stores the sign-in in the user's own application data directory. A user can therefore stop using your settings, for example by signing out, by deleting the app data, or by setting up their own inference provider in the app. For restrictions that still apply after a user does one of these things, you need controls outside the console: device management, your network, or your inference provider's access policies.